A weekend contributor named Tomás has fixed a bug in an open-source charting library. He works in his own GitHub fork, and he wants help following up on the pull request after he sends it to the maintainers.

Claude Code's `/ship` command suits this, because Claude reviews the change and then keeps working on the pull request from the session. That ongoing work is called a watch. From a fork, the order of steps differs from the usual one. Tomás pushes the branch and opens the pull request himself, and only then runs `/ship`.

One more condition applies to the watch. For it to start, his checkout must also have a remote for the repository that the pull request goes to, which here is the maintainers' repository. A clone whose only remote is the fork doesn't meet that condition. Running `git remote -v` in the shell lists the remotes that the checkout has.